**Timeline: AI and engineering at Block, as Bradley Axen told it in October 2026**

Bradley Axen, Head of AI Capabilities at Block (the company behind Square and Cash App), said that AI's largest effect on Block was on how the company builds things. His account runs in this order.

**2025.** The change began with tools like Claude Code, which at that time needed much more manual intervention. Running a company-wide code migration with AI was a long-held dream, and in 2025 it rarely panned out.

**Before Claude Fable 5.** Frontier models really shone only when handed a particularly well-shaped problem.

**Fable's release.** Axen called it "a big step change in how large a problem you could take on at once." He qualified this: many models had since begun closing the gap, and he rated Opus as very good too.

**2026.** AI became a major part of every large-scale code migration at Block. One migration could span hundreds or thousands of pull requests (individual proposed code changes), several repos and millions of lines of code. As models grew more intelligent, design and engineering effort moved toward designing the migrations, reviewing how agents behave and building more customer-facing features. For the first time Axen could remember since Block started using LLMs for code, the answer wasn't just "use the most frontier model 100% of the time." Fable was most valuable on big problems, and smaller models supplied much of the detail in code changes.

**The next phase.** Axen expected AI to reach customers through Block's products, for example by helping small businesses with back-of-house operations or helping Cash App customers manage their finances. He predicted that Block's products would increasingly be built on demand with AI for specific problems.